Developers who want Claude Opus 5.6 to answer with no thinking at all can't get that behavior through the Messages API. Trying it produces a 400 error with this text: `"thinking.type.disabled" is not supported for this model. Use "thinking.type.adaptive" and to minimize thinking, set "output_config.effort" to "low".` The request field behind the error is `thinking: {"type": "disabled"}`. Removing that field, or changing its type to `"adaptive"`, resolves this error on `claude-opus-5-6`.